**Lots of our caregivers speak Spanish. Zingage can handle that without callers having to say which language they want, right?**

Right. Anthropic's case study says that Zingage, the home care agent platform built on Claude, handles multilingual calls natively and detects the language directly from the caller's speech. English and Spanish were both fully live at the time of the case study. Additional languages were described as in development, so those two are the only ones that the case study reports as available for live calls.